A product manager at a marketplace company drops a long requirements document into chat and writes, "Quick one, can you look this over?" A colleague adds a second question that raises several issues at once in an area the company has never entered.

Neither request suits the `is-this-a-problem` skill in the product-legal plugin of Anthropic's `claude-for-legal` repository. That skill is built for triage, sorting a quick question in under a minute by matching it against the company's risk calibration table, and it lists cases where it should not be used.

A question that is actually complex, meaning multiple issues or a novel area, gets routed to launch-review or feature-risk-assessment. A request of the form "can you review this PRD" belongs to launch-review rather than triage. The requirements document therefore goes to launch-review, and the colleague's tangled question goes to launch-review or feature-risk-assessment.